Reading transcripts and checking shots is Claude's share of the work in one Claude marketplace plugin for interview footage, and building the edit is the share of a service called Eddie. Before either happens, the footage is uploaded to Eddie and Claude is handed the project link, after which the user makes a request. That workflow is the one set out in the listing for the Eddie AI plugin.